**Q: The pattern I learned was "Sonnet works, Opus advises." Now Claude Sonnet 5 with `claude-opus-4-6` errors out. What changed?**

That pattern depends on the versions. In the advisor tool (beta), some Opus models are not accepted as advisor by newer Sonnet executors, the executor being the request's top-level model:

- `claude-opus-4-6` cannot advise Claude Sonnet 5.6, Sonnet 5.5 or Sonnet 5.
- `claude-opus-4-8` and `claude-opus-4-7` cannot advise Claude Sonnet 5.6 or Sonnet 5.5.

Your pair falls under the first line, hence the `400 invalid_request_error`. For a Sonnet 5 executor, switching the advisor to `claude-opus-4-7`, `claude-opus-4-8` or `claude-opus-5-6` gives a valid pair.

The roles can even run opposite to your pattern: `claude-sonnet-5-6` and `claude-sonnet-5-5` are valid advisors for Claude Opus 4.8, Opus 4.7 and Opus 4.6 executors.